Token counting on the Claude API measures a conversation before it is sent. That check is useful because the API doesn't refuse a request whose input plus `max_tokens` is larger than the context window. Such a request is accepted, and if generation reaches the limit it stops there, with the response's `stop_reason` set to `model_context_window_exceeded`.